# Design note: who sees the Claude button, and when

Adding signing in with Claude (in beta) to a remote MCP connector with a Verified listing puts a Claude button on the login page of your authorization server. People who signed up with Claude have no password with you, so they rely on that button to return. Its audience changes as the rollout advances, so plan a way to control who sees it.

**While writing the code.** The work on the authorization server has two parts: adding the Claude button and handling Claude's request, which carries `idp_hint=claude` when the person selected **Continue with Claude**. At this point you try the flow on a test server.

**While testing the connector.** The changes now go to the authorization server that your listing actually uses. As long as the OAuth app is in testing, only your test users should see the button. To exercise the **How do you want to sign in?** dialog box that Claude shows when someone adds the connector, open the app from **OAuth apps** in the Claude Console, go to **Settings**, find the connector under **Connectors**, and click **Test sign-in**.

**When submitting the option.** After the app is published and its status is **Active**, show the button to everyone. Then switch to the organization's default workspace in the Console, open the app from **OAuth apps**, and on **Settings**, under **Connectors**, click **Submit for review**. Select the connectors whose servers use this app.

| Stage | Where the code runs | Button audience |
|---|---|---|
| Writing code | Test server | You, while trying the flow |
| App in testing | The listing's authorization server | Test users only |
| Submitting the option | The listing's authorization server | Everyone |